**A request body that passes the Claude API `2026-10-21` sampling rule**

This Messages API body is valid under API version `2026-10-21` partly because of what it leaves out:

```json
{
  "model": "claude-opus-5-6",
  "max_tokens": 1024,
  "messages": [{"role": "user", "content": "Hello, Claude"}]
}
```

Adding a sampling control, even one set to its default, turns the response into a 400 error, and the same happens to requests in a Message Batch. The fields to leave out are `temperature`, `top_p` and `top_k`. Developers on the newest major SDK or CLI release will find that the three options are gone from those tools as well.